A DevOps engineer wants structured scan output to feed into her tooling and wonders whether an agent typed those files by hand, which could let them drift from the underlying data. In the Claude Security plugin for Claude Code, a script produces them. `render_report.py` generates the machine-readable companions to the report from two inputs, `findings.json` and `votes.json`. The companions are the JSONL, the SARIF and the stamp. The plugin's report spec tells the Security Lead, the agent that writes the report at the end of a scan, not to hand-write any of the three. It also tells the agent not to restate the JSONL inside `CLAUDE-SECURITY-RESULTS.md`, because the markdown file is the part a person reads. She should use the generated files for tools and the markdown report for reading.